You have just saved a second entry under `routes` in `config/mcp-proxy.yaml`, and one step remains. The local Docker Compose stack from the MCP tunnels quickstart (Claude Platform, research preview) mounts that file into its proxy container, and a new route is followed by a restart of that container. The proxy's service name in `docker-compose.yaml` is `mcp-proxy`, so the command to run is:

```bash
docker compose restart mcp-proxy
```